**Q: Supplier is one of the anchor entities in the claude-for-manufacturing consolidated dataset, right?**

No. The anchors that the join hangs off are part, production work order, sales order, lot and asset. Supplier is a join key and lives on `purchase_orders`, which has one row per PO line and joins on part and supplier ID. The other non-anchor tabs include `inventory` (one row per part per location), `production_output`, `downtime_events` (one row per stoppage, joined on asset, with start, end and reason code), `inspection_results` (one row per measurement against spec, joined on lot or production work order), `maintenance_work_orders` (one row per maintenance ticket, joined on asset), `plan` (one row per part per date) and `ncrs` (one row per NCR, a nonconformance report).